# Decision guide: should your Messages API integration send `mcp-client-2026-11-21`?

`mcp-client-2026-11-21` is an MCP beta header for Anthropic's Messages API, where MCP stands for Model Context Protocol. According to the Claude changelog entry of December 18, 2026, sending it turns on a beta that lets Claude see images returned by tools on remote MCP servers. Three questions settle whether it matters to a given integration.

**Does the integration connect to remote MCP servers directly from the Messages API?** The beta is for developers who work this way, through the MCP connector, and the changelog lists its account type as API. If the answer is yes, continue.

**Do any of the server's tools return images in their results?** Image results are what the change concerns. Before it, Claude couldn't see an image that a remote MCP tool returned through the connector. All it received was a line of text saying that the tool had returned an image. An integration whose tools return charts or other pictures that Claude needs to see is the case that this beta addresses.

**Can this be the request's single MCP beta header?** Anthropic's condition for turning on the change is that `mcp-client-2026-11-21` is sent as the only MCP beta header. A request that currently uses a different MCP beta header would need to switch to this value.

When all three answers are yes, send the header, keeping in mind that Anthropic announced the feature as a beta.